A QA engineer is checking a colleague's change to the Anthropic Terraform provider. The ordinary test run passes, but she wants to see the change exercised against live cloud resources and notices that those checks never ran.

What she is missing are the acceptance tests. In anthropics/terraform-provider-anthropic, `scripts/test` on its own executes only the schema and unit tests. Acceptance tests are enabled with the `TF_ACC` environment variable, set on the same command:

```sh
$ TF_ACC=1 scripts/test
```

One warning comes with this command. Acceptance tests interact with real resources in the cloud and could incur fees, which is the reason they are off by default. She takes that possible cost into account before starting the run.